**Q: People keep saying "billing texture" when they talk about estimating what a Claude model/effort combination will cost. What goes into that calculation?**

Two inputs, multiplied: the model tier's token prices and a measured token profile. The profile has to be matched to the candidate's effort level. A low-effort candidate is projected from the banked profile of a low-effort cell you have already run, such as the old model at low effort from the round-0 diagnostic that precedes the search. Using your current best cell's profile at a different effort overstates the candidate by roughly the effort ratio. Priors alone are never an acceptable basis. In an eval-driven model × effort cost search these projections determine which cells are run and which are set aside, so each one needs a real measurement behind it.